**Q: Can Binder Gauntlet check that a design avoids a related protein and still works in our animal models' version of the target? What does it cost in compute?**

The guide for Binder Gauntlet, the binder-design skill in anthropics/life-sciences, covers this as selectivity and species cross-reactivity. Add a counter-target, which is a close homologue the binder must avoid, along with the orthologues your animal models need. Then ask Claude to refold every shortlisted candidate against each of them. The results go in section 3 of the validation dossier, the document that records the run's checks.

On compute, each extra chain adds roughly one screen's worth of jobs. These remain predictions: the guide says the binding assay is the first point at which anyone can say a design binds.